To keep her file tidy, Hana moved all of her Claude Code mod's code inside `register`, including a small helper that resends a prompt after an interruption. Now the mod fails validation.

The helper's location is the cause. Validation of a Claude Code mod refuses `$`, the mods API object that every hook receives first, when it is passed to a function declared inside `register`. Her retry wrapper `submitPrompt($, text)` takes `$`, so it goes above `register`, together with the `pendingText` variable where it keeps refused or dropped text. The `turn.complete` hook that calls the wrapper stays inside `register`.

```javascript
// Above register
let pendingText = null
async function submitPrompt($, text) {
  // Call $.prompt.submit and set pendingText if it is refused or dropped
}

// Inside register
on('turn.complete', async ($, e, next) => {
  // Resubmit pendingText with submitPrompt($, text)
  return next(e)
})
```

Hooks and helpers that receive `$` therefore sit in different parts of the file.